Answers in a crop-rotation planner run about three paragraphs, so the developer set a small output limit to match. On complicated farms, where Claude reasons at length first, that limit leaves little space for the plan itself.

In the Messages API, Claude's reasoning before the answer is called thinking, and it counts toward `max_tokens`. There is one limit for both the thinking and the answer, so the value has to leave room for the two together. This Python request gives Claude Opus 5.6 a limit of 16000:

```python
response = client.messages.create(
    model="claude-opus-5-6",
    max_tokens=16000,
    thinking={"type": "adaptive"},
    messages=[{"role": "user", "content": prompt}],
)
```

The thinking takes up part of that limit even though the response leaves its text out by default, so the visible length of an answer understates what the request used.